**A timeline of the day at Code w/ Claude 2026 Tokyo**

The agenda for Code w/ Claude 2026 Tokyo used Japan Standard Time throughout and spread its sessions across a Founder stage, a Builder stage and workshops.

- **08:30 – 09:30.** Check-in and breakfast opened the day.
- **Morning.** Talks on the Founder stage included "Building AI-native across industries with NTT, Mizuho and Mercari," and the Builder stage carried "What happens when domain experts can finally build."
- **11:45 – 13:30.** Lunch was scheduled.
- **Afternoon.** The program included the workshop "Tool, skill, or subagent? Decomposing an agent that outgrew its prompt," listed with Karan Sampath of Anthropic.
- **15:45 – 18:00.** A closing reception ended the schedule.

One session took the form of a contest. The agent battle, according to its session page, is a head-to-head build-off in which participants create agents on a shared game harness, the common game environment for all entries, and submit runs. A big-screen leaderboard receives scores and a live game feed as entrants compete for the top-performing agent in the room.

English was planned as the main language of sessions, with some in Japanese and flagged on the agenda. Simultaneous interpretation was offered live in both directions for the whole event, and office hours were conducted in English.

Recordings from the event, covering keynotes, demos and conversations with the teams behind Claude, are ready to replay.